Managed Agents on Claude Platform does not offer extended thinking, the setting in which a developer chooses how many tokens Claude should aim to spend on thinking through `budget_tokens`. That parameter works only on the Messages API. A developer building with Managed Agents who wants to influence how deeply the agent reasons sets effort on the agent's model. Effort takes the place of a developer-chosen thinking budget in that product.